**My team keeps some files with Microsoft and some with Google. How does Rockhopper MCP handle hooking up those accounts?**

Rockhopper MCP, listed in the Claude marketplace, includes a parallel set of three account-linking tools for each provider. For Microsoft they are `connect_microsoft`, `microsoft_link_status` and `disconnect_microsoft`. For Google they are `connect_google`, `google_link_status` and `disconnect_google`. As the names show, each set has one tool for connecting, one for link status and one for disconnecting. The two providers match the storage services that Rockhopper supports: it works on files enrolled in your Rockhopper workspace from Microsoft OneDrive, SharePoint or Google Drive.